A game studio's build agent locked up, and the engineer investigating finds no trace of the last thing it ran. Her code writes a log entry only after a command returns, and this one never did.

Applications using Claude's bash tool (`bash_20250124`) run the commands themselves, so they can keep a complete audit trail. Route every command through one wrapper that records the command before it runs and the output after it completes. Because the first entry is written up front, a command that hangs or breaks the session still leaves a record. In Python:

```python
import logging

logging.basicConfig(level=logging.INFO, format="%(asctime)s %(message)s")


def execute_and_log(session, command):
    logging.info("command=%r", command)
    output = session.execute_command(command)
    logging.info("output=%r", output[:200])
    return output
```

The `session` argument is the application's persistent bash session. The slice `output[:200]` limits the log entry to the first 200 characters, while the caller still receives the full output.